The `cocounsel-legal:deep-research` workflow, which runs Westlaw Deep Research in the CoCounsel Legal plugin, begins with a step called "Frame the query." Claude is told to extract the legal research question from the user's request in clear, natural language. If the user names jurisdictions, Claude uses up to three of them. If no jurisdictions are mentioned, Claude asks the user which jurisdiction(s) to use.